# Groups across a parent organization in Claude Enterprise

Some enterprises run several Claude Enterprise organizations under one parent organization. Groups behave differently from what a per-organization mental model predicts, and the Admin API reflects that.

## What a group is for

A group is the connector in role-based access control. Members belong to groups, custom roles are attached to groups, and a member with the organization role `managed` gets permissions by way of the custom roles on their groups. The abbreviation `rbac` marks this system in paths such as `/v1/organizations/rbac_groups` and in the scope names `read:rbac_groups` and `write:rbac_groups`.

## Who a group belongs to

No single organization owns a group. It belongs to the parent organization and to every organization under that parent. What an API caller can see then depends on the key:

* A key for one organization may hold the group scopes, and it reaches the groups available to that organization.
* A key that works across all organizations reaches every group.

Picture a parent with two organizations, Research and Sales. A script using a Research key works with the groups available to Research. A central team that wants the complete set uses a key valid across all organizations.

Custom roles follow the opposite rule, with one role catalog per organization. A group's `role_ids` can therefore name a Sales role that returns 404 when fetched with the Research key.

## Where a group came from

Each group records its origin in `source_type`:

| Value | Origin |
| --- | --- |
| `direct` | Created in claude.ai |
| `scim` | Provisioned by the identity provider |

The central team in the example can sort its full listing on this field to separate provisioned groups from ones that were set up by hand.